The dashboard of a cybersecurity quiz app reports that every request in last night's Claude batch succeeded, yet an editor finds that a few quiz questions were never properly answered. The import script checks only `result.type`.

That check is too narrow for batch processing, the Claude Platform feature that runs many Messages API requests asynchronously. When a safety classifier declines a batch request, the result still comes back with the type `succeeded`. The sign of the decline is on the message, whose stop reason is `refusal`. With the Python SDK, where `entry` is one item of the batch results, the script needs both conditions:

```python
result = entry.result
if result.type == "succeeded" and result.message.stop_reason == "refusal":
    print(entry.custom_id)
```

Counting `succeeded` results alone mixes answered requests with declined ones, so the dashboard should count refusals separately.